Between the moment a summary is written and the moment Claude resumes answering, the Claude Messages API normally leaves no gap for the client to act. An agent that wants its latest exchanges kept alongside the summary, or wants to add an instruction message, needs that gap. Threshold compaction, the beta feature behind header `compact-2026-01-12`, opens it when the `compact_20260112` edit sets `pause_after_compaction` to `true` in place of the default `false`.

```json
{"type": "compact_20260112", "pause_after_compaction": true}
```